"Marketplace couldn't be added" is a generic error that claude.ai user settings can show when you add a plugin marketplace from GitHub Enterprise Server (GHES), supported on Team and Enterprise plans. Check first whether your own GitHub Enterprise account is connected to Claude. The error appears without that connection even if the organization's GHES instance is configured and other users are connected. On other claude.ai surfaces, "Repository not found. If it's private, GitHub access is required" usually indicates the same gap.